**"How do you want to sign in?" on the Team plan**

For Team plan organizations, the **How do you want to sign in?** dialog box, part of the beta Claude sign-in option for MCP connectors, appears when a member first connects the connector. It appears once more if the member retries an unfinished first sign-in. When an Owner adds the connector for the organization, the dialog box is not shown. As on every plan, it is absent from the Claude mobile apps.